**Servers that need a separate download**

Cloud analysis data and workflows from 10X Genomics come through the txg-mcp server, tagged with the placeholder `~~genomics platform`. AI tools for scientific discovery from Harvard MIMS come through ToolUniverse, tagged `~~tool database`. Using either one means downloading a separate binary from that project's GitHub releases page. Both are optional MCP servers for the Bio-Research plugin, Anthropic's package for life science researchers in anthropics/knowledge-work-plugins.